`Organization` is the Common Room object type that represents companies already in the workspace. Compared with `ProspectorCompany`, the type for companies not yet in Common Room, it adds filters on signals, scores, segments, CRM data and custom fields. The prospect skill of the partner-built Common Room plugin assigns it three jobs: prioritizing warm accounts, finding expansion candidates, and spotting intent within existing pipeline.